**The plan-payroll skill: one worry, three skills**

Anthropic's Small Business plugin, published in the anthropics/knowledge-work-plugins repository on GitHub, includes a skill named plan-payroll. It runs what it calls the payroll-confidence chain, a fixed sequence of three other skills. First, cash-flow-snapshot forecasts cash across the payroll window. Second, invoice-chase ranks overdue invoices and drafts reminders so that any gap can be closed. Third, payroll-prep assembles timesheets, flags every anomaly and stages the run. Submission stays with the owner: the chain never presses the payroll button.

The design rests on a view of how owners think. According to the skill, "can I make payroll" and "run payroll" are one worry and not two questions. Splitting them across two sessions, it argues, is how a run gets keyed in at 11pm without anyone checking the bank balance first.

For that reason the skill is meant for any moment when payroll is the worry. Its listed trigger phrases range from the direct ("plan payroll," "payroll is due Friday," "can I make payroll") to the anxious ("will I have enough to pay the crew," "I need to run payroll but money is tight").

The foundation for the chain is the business's ledger, meaning its accounting system: MYOB, NetSuite, QuickBooks, Xero or Zoho Books. Other connections add detail. These are Gmail or M365, PayPal, Square, Stripe, and either Gusto or QuickBooks Payroll. The skill also falls back to CSV and timesheet uploads.

The plugin as a whole assists with small business workflows but does not provide financial, tax, legal or HR advice, and Anthropic says owners should review all outputs before use, with a qualified professional where appropriate.